**My save blew up with a Human Review message. Is the workspace now half-configured? And I thought any admin could just switch Human Review off.**

Nothing was partly applied. When a workspace save fails with an error saying that Enterprise Frontier Safeguards (EFS, in beta) needs Anthropic Human Review off, the save changed nothing. The same holds for an error saying that Anthropic doesn't offer Human Review of data in your own storage.

Turning it off takes two conditions, not only an admin's decision. Your organization needs Anthropic's approval to turn off Anthropic Human Review, and your organization's policy must not require Anthropic Human Review. Check both before you save the workspace again in the Claude Console.